**Breaking changes and data resets before general availability**

A publisher of a Model Context Protocol (MCP) server should expect that listing data may be reset and that changes may break existing behavior before the service becomes generally available. Those risks come from the preview status of the MCP Registry. Problems found during the preview belong in the GitHub issue tracker of the registry repository, at the address https://github.com/modelcontextprotocol/registry/issues.